Computer-use screenshots, generated plots and source PDFs need to be seen by whoever reviews an eval case, and a bare filename is not enough. The `/claude-api hillclimb` workflow, which iterates on a Claude app by running an eval, reading the failures and changing the codebase, asks for this whenever a flow consumes or produces visual or structured material. There are two routes to the artifact. With the lighter setup, the person opens the file at the path that references it. With the full report viewer, the runner fills ready-made slots and the artifact renders in the Transcripts tab.